# Notes for MCP server authors: how Claude Managed Agents treats your MCP Tasks

If you maintain an MCP server that Claude Managed Agents sessions call (beta, header `managed-agents-2026-04-01`), you can run slow calls as MCP Tasks. An MCP Task is a call that can outlast the usual time limit for an MCP tool and stay open for up to 24 hours. The agent does other work meanwhile, and the calling script receives the result when the task ends.

**Requirements.** Your server must support the MCP Tasks extension and protocol version `2026-07-28`, and the session must have async tools. Your server determines which calls become tasks.

**What the session sees.** The events match those of any other MCP tool call, and `agent.mcp_tool_result` arrives when the call ends. Progress that your server reports doesn't reach the agent. The calling thread remains `running` for the task's duration, so your users accrue runtime.

**When Anthropic's server stops early.** It checks the task's status until the task ends, but in cases such as these it closes the call with an error result:

- It ends the script, for example at an interrupt. You get a cancel request.
- Your task asks for input. A session can't supply input, so you get a cancel request.
- The call hits its time limit. You get no cancel request.
- You reject a status check, or status checks keep failing. You get no cancel request.

The work might still complete on your side after the call is closed, so don't assume that someone is still waiting for it.

**Budgets.** When a session reaches its budget cap and MCP Tasks are the only calls running on a thread, the server cancels them, ends their scripts, and closes those scripts' open calls, including calls waiting on the developer.